**Which stream event should my Claude API client trust for `input_transformations` if a fallback happens halfway through?**

The final `message_delta` event. After a mid-stream fallback, that event carries the `input_transformations` array that counts, so let it replace whatever you captured earlier in the stream.

In an ordinary stream with no fallback, the array arrives at the very beginning, inside the `message` object of the `message_start` event. A workable handler therefore stores the value from `message_start` and overwrites it if a fallback occurred.

The array lists thinking blocks from your history that the API dropped, or invalid ones that it let through. You get it by sending the beta header `thinking-binding-controls-2026-08-01` to a model that supports thinking.